`tool_use` inputs and the `text` entries inside a `tool_result` are size-limited in session transcripts from Anthropic's Compliance API. By default, each one is truncated to 10,000 bytes. On request, up to about 1 MiB can be returned for each. The limit applies to every input and every text entry individually, and it is the same for local sessions on users' machines and remote sessions in the cloud.